Funding a trial, supplying and supporting its sites, running monitoring and quality assurance, managing the eCRF (electronic case report form) and database, and reporting on safety all fall to one party. The same party files the IND or IDE, safety and annual reports and amendments, and closes the study out with a final report, posted results and archived records. In Section 10.5, "Key Roles and Study Governance," Anthropic's clinical-trial-protocol skill (anthropics/healthcare on GitHub) assigns this work, along with overall oversight, to the sponsor.